Three actions are open to a team that wants to expand how it uses Claude, by Anthropic's account of September 23, 2026: adding connectors and plugins, buying Claude-powered agents and products, and scaling with service partners such as consulting firms or system integrators. Anthropic placed all three customer options in one location, the Claude Marketplace.